**403 `user_profile_billing_not_authorized`**

`user_profile_billing_not_authorized` is a `403` from the Claude API in linked billing (Claude Platform OAuth, beta). It means that no connection lets the request bill the user profile that it names, where a connection ties a customer's Claude organization to one of your user profiles. The response gives no reason. A request that also fits a cause of `user_profile_not_billable` can receive either code, for example one sent with the wrong credential for a customer who isn't linked. Handle the two codes together, and check the other code's causes when one set doesn't explain the refusal.